A rejected compaction request in a tool-using Claude API conversation can come from where the history was divided. If the older portion ends on an `assistant` message that calls a tool, while the result sits in the portion held back, the API refuses to compact it. Moving the division so that the call and its result are both summarized or both kept resolves the open call. This constraint governs the cut point in keep-tail compaction, which is in beta.